**Error messages often quote file paths or bits of data. Could that leak through error reports from the Claude Science desktop app?**

The app strips that material out on the member's computer before a report is sent. Redaction removes the error messages themselves and blanks any code locations that fall outside Claude Science's own code. A report holds no conversation content, research data, file contents, or file paths. Usernames, account identifiers, and organization identifiers are absent as well. These details describe the standalone Claude Science desktop app, which has closed. Access ended on December 16, 2026, or January 8, 2027 for Enterprise, and Claude Science is now in Claude.